# Reproducing a paper's statistics with Claude

A statistical claim in a paper, such as a group mean or a p-value, summarizes a calculation that the authors ran on their data. When a reader has that data, the calculation can be repeated. Claude in Claude.ai does this by parsing the manuscript, extracting each statistical claim, and rerunning the corresponding analysis on the raw data files the reader has uploaded. The result shows whether the data supports the study's conclusions.

Alongside the recalculation, a reader can ask Claude to flag problems it notices. Typical ones to name are a test that is wrong for the data type, sample sizes that fail to add up, and p-values that look mathematically questionable.

A Claude Academy example about sleep deprivation in mice shows these categories in practice. The manuscript stated n=12 per group, while the data held n=11 for the control group. Corticosterone had been measured before and after in the same mice, yet the authors used an unpaired t-test; the paper reported p=0.003, and the paired test gave p<0.001. Two other p-values were imprecise: 0.004 reported against an actual 0.0001, and 0.02 against 0.026. The methods also described "unpaired t-tests for between-group comparisons," although the corticosterone samples were paired.

Such findings still call for the reader's judgment, which is why the best papers to begin with come from one's own field. A specialist can tell whether a flagged item is a real error or a misunderstanding of how the field normally works. The same expertise applies when Claude reports that everything checks out, since the reader can then assess whether Claude tested the right assumptions.